`ANTHROPIC_API_KEY` is the variable that supplies the API key to the computer-use-best-practices quickstart in anthropics/claude-quickstarts. It can be exported in the shell as an environment variable, or placed in a `.env` file at the repo root, which is made by copying `.env.example` and then editing the copy:

```bash
cp .env.example .env  # then edit .env
# or: export ANTHROPIC_API_KEY=...
```